Users of Devon's recipe chat app complain that answers take a while to start appearing. He has been wrapping each call in a hand-written timer. The app sends its requests to the Claude API's OpenAI-compatible endpoint, `POST /v1/chat/completions`.

The API's OpenTelemetry spans already measure this wait. On the `anthropic.chat.completions.create` span, `gen_ai.response.time_to_first_chunk` is a `double` that gives the seconds to the first chunk that has content or a tool use. It appears only on a streaming response's span, so Devon's non-streaming calls won't have it.

To see what a slow reply said, he can read `gen_ai.output.messages`, a content attribute. It works as on `anthropic.messages.create`, where it is a JSON string with the reply as one `assistant` message. On this span it holds only the text and the tool uses that the OpenAI-compatible endpoint returns.